**I have Admin API scripts that send an `sk-ant-admin` key. Can I run them unchanged on Claude Platform on AWS or on Google Cloud?**

No, two things change. On Claude Platform on AWS and on Claude Models on Google Cloud (Anthropic managed), Admin API requests go to the platform's own base URL. For Google Cloud, that's specifically the organization-level base URL.

Authentication differs as well. You use the cloud platform's credentials in place of the usual Admin API credentials, which are the Console Admin API key (`sk-ant-admin...`), the `org:admin` access token, and organization-scoped personal or service account keys.

Check the endpoints your scripts call too, because each platform has its own list of available Admin API endpoints. The workspace endpoints on `/v1/organizations/workspaces` appear on both lists.